**How many AWS options give me cited answers?**

*I'm new to Claude and a bit lost among the Amazon offerings. Which of them can show the passage an answer came from?*

Three of them can. The feature is called citations: you supply documents, and Claude returns the exact text that supports each claim it makes. The AWS routes that support it are:

- Claude Platform on AWS
- Amazon Bedrock
- Amazon Bedrock (bedrock-runtime)

The two Bedrock entries count as separate routes, and both have the feature. Support looks the same across all three: citations are available in the Messages API, and all Claude models are included. Since none of the three has an edge on citations availability, you can decide among them on other grounds.